**Q: So this is odd. Our job that lists pending user profiles through the Claude API usually works fine, but today it came back once with `overloaded_error`. Did we send something malformed?**

That error doesn't point to a malformed request. On the beta List User Profiles endpoint, `GET /v1/user_profiles`, a request that uses the `enforcement_status[]` filter, such as `enforcement_status[]=pending`, fails with `overloaded_error` when a profile's enforcement actions cannot be read for the moment. The condition is a temporary one, so your job should expect this error on filtered listings and handle it.

It differs from `invalid_request_error`, which the same filter produces under the `user-profiles-2026-09-04` and earlier beta headers. That second error depends on the header you send.